A flashcard app's mockup shows a welcome screen where students enter with the Claude account they already have. The backend calls Claude through the company's Google Cloud project, and the developer is looking for where to register the app.

Signing in with Claude (beta) isn't supported on Claude Models on Google Cloud (Anthropic managed). There is a workaround: create the app in an organization on the first-party Claude API. The Anthropic organization that Google Cloud setup created is not the place for it.

Before finalizing the architecture, the developer should strike three more items from any design for this offering. MCP tunnels aren't available, linked billing (beta) isn't available, and workload authorization grants (beta) aren't available. The MCP connector (beta) is a different feature from MCP tunnels, and it is among the supported Messages API features.